**The plan summary in the QuickDesign skill's narrative-arc reference**

QuickDesign's narrative-arc reference, part of the QuickDesign skill in the anthropics/claude-plugins-community repository, says where the storyline of a multi-segment video should appear. After Claude writes one line describing the beat (the story moment) of each segment, it is to surface those lines in the plan summary, the outline that the user sees ahead of generation. The stated reason is "so the user can okay or redirect the arc before generation burns credit."